Anthropic's guide "Building an AI-native revenue organization" covers the pitfalls that stall org-wide rollouts, meaning rollouts of Claude across a whole sales organization. It also provides checklists for getting started. The guide, published on September 15, 2026, is written for revenue leaders and includes these items along with a maturity model and a three-phase rollout plan.